Valid credentials for access to the LSEG MCP Server, together with LSEG data entitlements covering the relevant product offerings, are both required by the plugin that prices bonds, analyzes yield curves and values options on LSEG data. Installation takes a single command:

```
claude plugins add LSEG
```

That command adds the LSEG Financial Analytics Plugin.